**My understanding is that prompt-based stop hooks in Claude Code give you no say over which model evaluates them. Correct?**

No, that changed in Claude Code 2.0.41. The release added a `model` parameter to prompt-based stop hooks, which lets you specify a custom model for hook evaluation. Hooks got a second change in that version, on the SDK side: support for custom timeouts.

Outside hooks, 2.0.41 gave plugins support for sharing and installing output styles. It also changed teleporting, so that teleporting a session from web sets the upstream branch automatically.